**I want alerts about our storage buckets and encryption keys from Claude Platform. How do I pick what a webhook endpoint receives?**

List the event types in the endpoint's `enabled_events` when you create or update it. An organization webhook endpoint (beta, Claude API) receives the types named there.

Three groups to know:

- **Customer-owned storage events:** one of your buckets fails Anthropic's daily check, or passes it again.
- **Encryption key events:** your key management service (KMS) keeps refusing one of your customer-managed encryption keys, or the key works again.
- **User profile events:** Anthropic restricts or bans one of your user profiles, or that restriction or ban ends. Delivery of this group isn't live, and Anthropic doesn't send these events.

Other event types exist too. The API reference for creating an endpoint lists them under `enabled_events`.